**I wrote a generator that yields file chunks so I never hold the whole file in memory. Which argument takes it on `client.put()`? This is the `anthropic` Python SDK 1.x.**

Give the generator to `content=`. On the client's low-level HTTP methods, `content=` carries raw payloads and the iterators used for streaming uploads, and that holds for `client.post`, `client.put` and `client.patch` alike.

```python
def chunks():
    yield b"first part"
    yield b"second part"

client.put("/v1/example", content=chunks(), cast_to=httpx2.Response)
```

Keep it away from `body=`. In 1.x, whatever you pass as `body=` to `client.get`, `post`, `put`, `patch` or `delete` is always serialised to JSON, so that argument suits only data you want sent as JSON. The path `/v1/example` above is a placeholder for your own.